**Sending one setting to a channel that may already be set up**

A provisioning script often doesn't know whether a Slack channel has a Claude Tag settings record yet. It can send the setup request anyway: if the record exists, only the settings included in the request are applied, the rest stay untouched, and the channel comes back with `200`, the status that a fresh setup returns too. This is how Set Up Slack Channel behaves in the Claude Tag API, which is in beta and open only to Claude Enterprise organizations.